**Looking up why a session or a single thread stopped**

The reason for a stop in Claude Managed Agents is available at two levels, both through a field named `stop_reason`. When the question concerns the whole session, the event to read is `session.status_idle`. When it concerns one thread, the event is `session.thread_status_idle`. A thread's other transitions arrive as `session.thread_status_running`, `session.thread_status_rescheduled` and `session.thread_status_terminated`. Expect thread status events mainly, though not only, in multiagent sessions.